**Key rotation, egress control, and who owns them**

Rotating and storing the environment key, limiting outbound network traffic, hardening the sandbox image, and keeping one session apart from another are all tasks that Claude Managed Agents (beta) can leave with your team. They land on you when you run the worker, the program that executes the agent's bash and file tool calls on your machines. That arrangement is called a self-hosted sandbox. With the default cloud environment, Anthropic runs the sandbox and you operate nothing. The key duties fall away on Claude Platform on AWS and Claude Models on Google Cloud (Anthropic managed), where workers authenticate with platform credentials.